An agency owner looks after dozens of clients and cannot review each one's advertising in turn. He wants the same check applied to all of them, with a compact result that shows where to look first.

`portfolio-analyst`, included in the Windsor.ai for Paid Media plugin for Claude, runs the same Windsor.ai review across many accounts at once. Those accounts can be every client of an agency, or every brand, site, location or market of one business. It returns one row per client or brand, with flags. The agency owner gets a row for each client. A single company with several brands would get a row for each brand. Multi-step work on just one business or client belongs to the plugin's `paid-media-analyst`.